Agent Identity is how tools with an API are configured in Claude Tag, Anthropic's @Claude product for Slack. With tools set up this way, Claude can query, act and report back in the thread where the work is happening. Claude acts under its own identity in the organization's systems. Admins configure access once, and everyone else just types @Claude.